**Q: We have our own eval runner, and one agent in our system sits behind another team's endpoint. I gather the single-agent-loop skill uses our tooling and won't edit that agent?**

Right on both counts. The skill, in Anthropic's single-agent-loop-kit repository, tells Claude to use what the team already has: its evals, its runner and its idioms. Claude is not to bring in a framework. An agent that is run by another company or sits behind another team's endpoint gets flagged, not edited. A related rule governs the verdicts Claude gives on your subagents. Every verdict cites evidence, either a file and line or a number from the traces, and Claude says when something is inferred.